Editors at a local news site are happy with the story outlines their Claude-powered tool produces. Their one complaint near deadline is the wait. The developer's first idea is to cut back how much Claude reasons so that text appears earlier.

That idea targets the wrong control. Thinking is the step in which Claude works through a problem before answering, and adjusting it is meant for other situations: wanting to see how an answer was reached, getting shallow answers to hard questions, paying for more reasoning than routine requests need, or running long agent tasks whose progress users can't follow. The editors have none of those problems. They want the outline they already get, delivered earlier.

On Claude Platform, fast mode is the feature for getting the same response written sooner. The developer should use fast mode and leave the thinking configuration as it is.